**Four services, four languages: how do I bring each Anthropic SDK up to date for tracing?**

*We have Python, TypeScript, C# and Go codebases calling Claude, and I'm writing the OpenTelemetry rollout ticket.*

Each service needs the latest Anthropic SDK version, installed or upgraded with its own package tool:

```bash
# Python
pip install --upgrade anthropic

# TypeScript
npm install @anthropic-ai/sdk@latest

# C#
dotnet add package Anthropic

# Go
go get github.com/anthropics/anthropic-sdk-go/v2@latest
```

Copy the names carefully. The Go module path includes `/v2`, the npm package sits under the `@anthropic-ai` scope, and the .NET package is capitalized as `Anthropic`. These commands cover the Anthropic SDK only. Any service that doesn't use the OpenTelemetry SDK yet also has to install it, with a console exporter for printing spans.